**Picking up a paused Claude Managed Agents session from a different client: which calls are mine to answer?**

*A teammate's script may have handled some already.*

Start from the latest `session.status_idle` event. In Claude Managed Agents (beta), its `stop_reason.event_ids` lists the tool calls to answer when you reconnect to a paused session. Skip a call in either of these cases:

- Its session thread has terminated.
- Its session thread already shows an `agent.tool_result` or `user.custom_tool_result` for it that you didn't send.

If the session uses async tools, the idle event's list can be incomplete, so also answer calls in the event history that still wait for you. With the Python SDK, `client.beta.sessions.events.list(session.id)` returns that history.